**Order of work when building a Claude Desktop on 3P configuration**

An administrator who knows how the configuration reference groups settings will find the same grouping in the sidebar of Claude Desktop's in-app configuration window for third-party (3P) inference. The sections are filled in moving down that sidebar, covering the ones a given deployment calls for. One section comes before the rest as the starting point, and its name is **Connection**.